The `session_id` on a successful deployment run, the record Claude Managed Agents (beta header `managed-agents-2026-04-01`) writes for each trigger attempt, identifies the session that the firing created. That session needs no special monitoring mechanism. It is followed the usual way, through the event stream or through webhooks. A failed run has no session to follow, since its `session_id` is `null` and it carries an `error` instead.